**Four services that run the user profile ID check**

Per-request validation of a user profile ID, the `uprof_` value that names an end customer, happens on these services:

* the Claude API
* Claude Platform on AWS
* Claude Models on Google Cloud (Anthropic managed)
* Microsoft Foundry deployments hosted on Anthropic

Each of them checks the ID on every request. When the check fails, the response has status `400` and error type `invalid_request_error`. Amazon Bedrock and Claude Models on Google Cloud (Google managed) are not part of this list, and how they check the ID is described separately per platform.